An executive assistant has to reserve a luxury hotel for a director's board meeting trip. The date might move, so he wants to know what cancelling would involve. He also wants the total price, and he has heard that rates through travel advisors can come with extras.

The FlyBest Hotels — AI Travel Booking plugin, listed in the Claude marketplace, addresses these questions. According to its listing, it compares live public rates and travel advisor rates at luxury hotels. The listing says the comparison shows totals, cancellation terms and Advisor Exclusive Benefits, and it gives breakfast for two or a hotel credit as examples of those benefits. The assistant can set the public rate against the advisor rate, check the total and the cancellation terms, and see which Advisor Exclusive Benefits are shown before deciding what to book.